Automatic reviews in Claude Code Review skip two kinds of pull request: drafts and pull requests from forks. Pushes to either kind don't add reviews. This adjusts the review count that a repository's **Review runs** setting would otherwise produce, and the number of reviews is one of the two things that determine an organization's Code Review spend.